`setting_sources` in Python and `settingSources` in TypeScript control which settings files a Claude Agent SDK application loads. Shell command hooks live in those files, so once you set the option it has to include the source that holds them. The `"project"` source loads `.claude/settings.json`, hooks included.

```python
options = ClaudeAgentOptions(
    setting_sources=["project"],  # Loads .claude/settings.json including hooks
)
```

```typescript
const options = {
  settingSources: ["project" as const] // Loads .claude/settings.json including hooks
};
```